Watching what an agent does after its cron schedule launches it works just as it does for any other session in Claude Managed Agents (beta): read the event stream, or receive webhooks. The missing piece is knowing which session the firing created. That link is on the deployment run, the `drun_` record of the trigger attempt, whose `session_id` field is filled in when session creation succeeded.